Rafael, a mobile developer, asked Claude to hand a test investigation to a helper while continuing on a UI change. On his laptop everything paused until the helper was done, while a teammate's session carried on with the main work. They could not explain the mismatch.

The helpers are subagents, agents that Claude launches for delegated tasks in Claude Code. Running them in the background had been a gradual rollout, which would account for two people seeing different behavior. Claude Code 2.1.198 (July 1, 2026) made background execution the default: Claude kept working while subagents ran and was notified when they finished.

Because it became the default in that release, Rafael's step is to check `claude --version` and update if he is below 2.1.198. Claude can then proceed with the UI change while the test investigation runs.